When your app searches its store for a linked customer's OAuth access token and finds none, the right move is to halt there, before any Anthropic SDK client is constructed. Carrying on means that the client receives a null token, and it might then authenticate with your own credential so that you pay for the customer's request. In Claude Platform Linked billing (beta) with Python, the check goes ahead of `anthropic.Anthropic(auth_token=customer_access_token)`.